# How to track a URL mode elicitation to completion in an MCP client

In the Model Context Protocol (MCP), URL mode elicitation lets a server send the user to an external URL for an interaction the client never sees. These steps follow SEP-1036 (created 2025-07-22, status Final), a historical record of the accepted design. Consult the current specification for authoritative requirements.

1. **Return the user's choice.** Reply to `elicitation/create` with a result whose `action` is `"accept"`, `"decline"` or `"cancel"`, the model shared with form elicitation. Do not mark the task as done on `"accept"`. That value means consent only, and the outcome stays unknown to the client unless the server sends a completion notification.

2. **Expect a gap.** The server does not block while the user works. Payments and external authorization can take minutes or more, and some are abandoned and never finish, so the flow is disconnected by design.

3. **Listen for completion.** Servers SHOULD send this message when the out-of-band interaction ends:

```json
{
  "jsonrpc": "2.0",
  "method": "notifications/elicitation/complete",
  "params": {
    "elicitationId": "550e8400-e29b-41d4-a716-446655440000"
  }
}
```

4. **Check the ID.** The notification MUST name the `elicitationId` set in the original request, and the server MUST address it only to the client that initiated the elicitation request. If the ID is unfamiliar or already marked complete, your client MUST ignore the message.

5. **Act on a valid notification.** Your client MAY retry a request that failed with a URL elicitation required error (`URLElicitationRequiredError`, code `-32042`), update what the user sees, or continue the interaction some other way.

6. **Plan for silence.** The notification might never arrive. Never wait on it indefinitely; your client SHOULD offer the user a manual way to continue.